Claude Platform on AWS and Claude on Amazon Bedrock differ, according to Anthropic, in who runs the service. Claude Platform on AWS runs on infrastructure that Anthropic manages. On Amazon Bedrock, AWS is the data processor. Anthropic drew this distinction when it announced that Claude Platform on AWS was generally available.